A nonprofit team that rebuilds the same report each month is the audience Anthropic addresses when it asks attendees to bring such a report and learn how Cowork can produce it. Over one hour, a real nonprofit deliverable gets built live and is then scheduled, with the aim that the following month's edition is done before anyone requests it. The session is the on-demand webinar "Cowork for Nonprofits," featuring Alex Lyons and Melissa Heinz of Anthropic. Cowork itself is Claude that takes on handed-off work and returns a finished output.